Direct registry feeds, deadline automation and annuity payment services are features that Anthropic's ip-legal plugin attributes to IP management systems such as Alt Legal, Clarivate, CPA Global and Anaqua. For a portfolio of several hundred assets, the plugin's own tracker is no substitute for one of those systems. Its best fit is a smaller portfolio, or a role as a lightweight layer showing what the system of record holds. That tracker is the `/ip-legal:portfolio` skill in the claude-for-legal repository.